**What do I need to audit in my Claude Plugins API code after the January 2027 change to Git-synced plugins?**

Search for two patterns: code that treats a plugin's newest version as the served version, and code that looks for failed updates in the plugin's scan result. Both need updating.

The reason is a change from January 7, 2027. A Git-synced update to a member-owned plugin can now wait for its content scan while the member keeps the version they already have. During that wait, the newest version is not the one being served. The change reaches organizations gradually, so your organization may not show the new behavior at the same time as others.